**Q: Where can I view my Compliance API key's full secret again? I think our copy lost a few characters.**

You can't view it again, because the full secret is shown only once, when the key is created. A truncated or altered value matches no usable key, so the Compliance API returns a 401 `authentication_error` with the message `API key is invalid.`

First compare the value that your client sends with the secret you stored at creation. If they differ, the problem lies between storage and the request, and you can correct it there. If they match and the stored copy itself is wrong, create a new key and switch your integration to it. Resending the same value won't succeed.